**Claude apps gateway: version pinning and patching**

Claude apps gateway runs at the version that you pin in your own container image. Fixes shipped in new Claude Code releases, security fixes included, reach your deployment only when you update that pin and redeploy. Until you do both, the running gateway stays on the old code. Put the gateway on the same patching cadence that you use for other services that hold production credentials.